Picking a destination for Claude API traces can start from the vendors Anthropic has already named. Ten of them are Splunk, Snowflake, Sentry, Raindrop, Pydantic Logfire, PostHog, New Relic, Mixpanel, LangSmith, and Langfuse. The other nine are Honeycomb, Grafana Cloud, Elastic, Dynatrace, Datadog, Databricks, Braintrust, Arize AI, and Amazon CloudWatch Omni. These 19 make up the partner platforms for Claude OpenTelemetry tracing, and unnamed platforms remain usable when they accept the OpenTelemetry Protocol (OTLP).